**Calling Zoom APIs for my own account versus for my users: same app type or different?**

Different, going by the decision guide in the App Types reference of the partner-built Zoom plugin for Claude. When a backend calls APIs for your own account, the guide recommends Server-to-Server OAuth, the Zoom Marketplace app type for backend automation without user authorization. When the calls are made on behalf of users, it recommends a General App, the modular type, with either Admin or User OAuth. The deciding question is whom the calls are for: your own account, or the users your app acts for.